**Data-driven decisions about AI coding assistance**

Deciding about AI coding assistance on the basis of data takes tools and metrics, whether the decision belongs to one developer working alone or to a manager responsible for a large engineering team. Supplying those tools and metrics to both groups is the stated aim of a guide to return on investment (ROI) for Claude Code. That document is the Claude Code ROI Measurement Guide, found at anthropics/claude-code-monitoring-guide on GitHub.